**Parallel work on complex tasks**

Complex work is the condition under which several agents might run at the same time on a user's task. These are called sub-agents, and Claude may start them while working in Claude Cowork, a mode of the Claude desktop app. Anthropic's product guide puts it in one sentence: "For complex work, it may spin up multiple sub-agents running in parallel."